Picture a conversation about a database migration while instructions for PDF extraction are also available to Claude. Until PDFs become relevant, the PDF instructions cost only their name and description, which were pre-loaded at startup. The `SKILL.md` body stays unread until then, and any extra files are read only when needed. This is how Agent Skills enter Claude's context. The deferral does not excuse wordiness, since a loaded `SKILL.md` takes room that the conversation history and other context also need.